**Giving a `ui.render` hook realistic input in a mod test**

A Claude Code mod test has no live session, so the test author writes the input that the mod's `ui.render` hook would normally get. For a pane, that includes a title, focus, body width, placement, scroll position and view under `props`, beside the plugin, component, request ID and viewport. To learn which props a render site receives, check the type declarations. The finished object, with a `surface` naming the app, goes to `$.ui.mount`, as this TypeScript shows.

```typescript
const PANE = {
  plugin: 'hello-tabs',
  component: 'Pane',
  requestId: 'hello-tabs',
  viewport: { columns: 100, rows: 30 },
  props: {
    title: 'Hello tabs',
    isFocused: true,
    bodyColumns: 60,
    placement: 'inline',
    scroll: { offset: 0, bodyRows: 10 },
    view: {},
  },
} as const

// Inside the test body
const ui = await $.ui.mount({ ...PANE, surface: 'desktop' })
```